Second zero, in Anthropic's measured runs, was the first token of the first response rather than the start of the task. Anyone reproducing the numbers should also match the other conditions: streaming with `max_tokens` at 128,000, adaptive thinking at its default, and production safety classifiers enabled, all on the Claude API. The model was Claude Opus 5.5, whose default effort level is `medium`. These conditions describe the September 24, 2026 elapsed-time experiments, which showed agents a marker such as `[elapsed 252s]` along with a sentence saying that time matters.